**Large tool catalog, tiny fraction used per request. What's the Claude API answer?**

Tool search. It is a server-side tool in the Claude API that lets Claude discover tools dynamically from a big library, so the full set of definitions doesn't have to be loaded into the context window. The situation it suits is the one you describe: many tools available, only a few relevant to any given request. An internal assistant with tools for billing, calendars, deployments and ticketing is a typical case, since one question rarely touches more than a couple of them. Tool search is about discovery, with Claude finding what it needs on its own. When your application should decide explicitly which tools are available, mid-conversation tool changes (beta) are the feature for that.